Reviewing a contractor's pull request, Samir spots a field on an agent definition that his editor underlines as unknown. The project is a TypeScript app that uses Claude through Amazon Bedrock, and its SDK is pinned at 0.34.0. He suspects a typo.

The field, `execution_identity`, is real. Anthropic's TypeScript Bedrock SDK, `@anthropic-ai/bedrock-sdk`, added `execution_identity` to Managed Agents agents in version 0.35.0, released on 2026-10-14. Samir's pin predates it, so the package has to move to 0.35.0 or later.

Two other releases affect how far he goes. Support for Claude Managed Agents on Amazon Bedrock arrived in 1.2.0 (2026-12-01), and reaching it means passing the breaking change in 1.0.0. Version 0.35.0 also added OpenTelemetry tracing, so an app with a global tracer provider starts exporting SDK spans unless tracing is disabled.